**My understanding is that each thinking block is validated independently, so losing one mid-history or shuffling a couple affects only those blocks. Our serializer sometimes does both. Claude Mythos 5.2.**

That understanding is wrong for models with preserved thinking, Claude Mythos 5.2 included. The Claude API accepts only a contiguous window of the original `thinking` blocks, in their original order. Delete one from the middle, or reorder them, and the check fails on the block after the gap and on every block following it.

With six blocks and the third missing, the fourth, fifth and sixth all fail. Under the `drop_block` setting you lose that reasoning, and under `error` the request fails. Fix the serializer to echo assistant content exactly as received. Deliberate removal is safe only from the oldest or newest end.